**Access errors on Claude's IP allowlist API: how do I tell a bad credential from an organization-level block?**

Check the status and `error.details.error_code` from the Admin API's IP allowlist endpoints (beta).

Credential problems:
- 401: it's missing, invalid or scoped to a workspace, or it was created for a parent organization and not in one of its organizations.
- Plain 403: the Enterprise Admin API key lacks the scope, or the linked account's role can't manage the allowlist.

Organization problems:
- 400 `organization_type_not_supported`: the type isn't served, such as an organization no longer on Claude Enterprise. Use a credential from a Claude Console or Claude Enterprise organization.
- 403 `ip_allowlist_changes_disabled`: Anthropic sets the list, so you can read it but not replace it. Contact Anthropic support.